Trial records in Anthropic's Clinical Trial Forecast skill hold values copied exactly from the registry. Dates stay as the registry gives them (YYYY-MM-DD or YYYY-MM), status keeps its upper-case form such as `RECRUITING` or `COMPLETED`, and phases are a list, for example `["PHASE2"]`. For trials that are recruiting, not yet recruiting, enrolling by invitation or active, every site's facility, city and country is kept, because the competitive-landscape tables come from them.